**Q: We negotiated a discount, but the CCU price on our Claude Platform on AWS bill is still $0.01. Did the discount get missed?**

An unchanged unit price is expected and doesn't show that anything was missed. The Claude Consumption Unit (CCU), the unit used for marketplace invoicing, stays fixed at $0.01 USD. Negotiated discounts are applied when token usage is converted to CCUs, so they appear as fewer CCUs metered.

Suppose your usage rates at $200 and your discount were 10 percent. The discounted $180 would be metered as 18,000 CCU, compared with 20,000 CCU undiscounted. Look at the CCU quantity to check your discount. Claude in Microsoft Foundry handles discounts in the same way.